**Q: Two workflow runs, one session, lots of threads. How do I tell which belongs to which?**

Group on `workflow_run_id`. In Claude Managed Agents dynamic workflows (beta), a thread created for a run carries that run's `workflow_run_id`, an ID that starts with `wrun_`. The `session.thread_created` event that announces the thread carries the same value, so you can file a thread under its run as soon as it appears.

For every other thread, and for the `session.thread_created` announcing it, `workflow_run_id` is `null`. A null check therefore separates run threads from the rest, and the value itself sorts them by run.